Changing the model partway through composing a prompt became possible in Claude Code on December 11, 2025. Version 2.0.65 tied the action to a keyboard shortcut that differed by platform. A macOS user pressed option+p, while someone on Windows or Linux pressed alt+p to switch models.